What does a Claude Managed Agents (beta) agent do if it asks for strategic guidance in the middle of a turn and the request goes wrong? It gets a generic notice and continues working, and its turn is not failed. This holds for any failure of a consultation with the advisor, the model enabled through the `advisor` member of the agent's `multiagent` block and consulted only by the primary thread.